**Reviewer rejected my `httpx2.Client(...)` passed to Anthropic. Why?**

*It's the right package, no error is raised, and I only wanted to add a proxy. What's the objection?*

An `httpx2` client is the accepted type for `http_client`, but the Anthropic Python SDK has default configuration, such as timeouts and connection limits, that you ensure is preserved by using its own classes. Choose `DefaultHttpxClient` over a raw `httpx2.Client`, and `DefaultAsyncHttpxClient` over `httpx2.AsyncClient`, when customizing proxies or transports.

You can set it for the whole client or per request:

```python
from anthropic import Anthropic, DefaultHttpxClient

# In the constructor
client = Anthropic(
    http_client=DefaultHttpxClient(proxy="http://my.test.proxy.example.com"),
)

# Per request
client.with_options(
    http_client=DefaultHttpxClient(proxy="http://my.test.proxy.example.com")
).messages.create(...)
```